On his second week with Claude Code, a student building a portfolio site notices a short line in the terminal: "Saved 2 memories". The next day another one reads "Recalled 2 memories". He never asked for either and wonders what happened.

Both messages come from auto memory, the Claude Code feature through which Claude keeps its own notes from one session to the next. It is on by default in local sessions. A message like "Saved 2 memories" means Claude is updating those notes, and one like "Recalled 2 memories" means Claude is reading them. Claude doesn't save something in every session; it judges whether the information would be useful in a future conversation. To see what was saved, the student can run `/memory` in the session.